A plant controller is puzzled that a tidy comparison table picks the priciest of several designs, although every cell is filled and the sums check out. The trade-study-report skill in the Claude for Manufacturing plugin describes this failure. If a cost criterion is scored so that a higher number wins, the table looks completely normal: every cell is populated, every total computes, the ranking is internally consistent, and it recommends the most expensive option with full confidence. Nothing in the arithmetic signals the error. Only checking the stated direction (lower is better for cost) against what was actually computed catches it. The skill says the cause is not confusion about which direction is correct, but a scoring convention entered backward in a spreadsheet cell and never checked again.